**Making an AWS KMS key known to your Anthropic organization**

An administrator who holds the ARN of a key in AWS KMS and wants to use it as a customer-managed encryption key (CMEK) first has to register it. The ARN does not go in a top-level argument. It sits inside `provider_config` as `kms_arn`, next to `"type": "aws"`. In the Anthropic Python SDK, the Admin API resource that handles these keys is `client.beta.organization.external_keys`, and its `create` method performs the registration. Organizations on Claude Platform on AWS cannot copy this snippet as written, because the client there differs.

```python
registered = client.beta.organization.external_keys.create(
    display_name="prod-key",
    geo="us",
    provider_config={"type": "aws", "kms_arn": "arn:aws:kms:..."},
)
print(registered.id)
```